`default` in a Claude Managed Agents trace URL stands for the Default workspace. The address, under the `managed-agents-2026-04-01` beta, contains the workspace first and the session ID last. For session `sesn_abc123` it reads as below. When the API key belongs to some workspace other than Default, that workspace's ID is written in place of `default`.

```text
https://platform.claude.com/workspaces/default/agents/sessions/sesn_abc123
```